**List Tunnel Certificates**

List Tunnel Certificates returns the certificates of a tunnel in Anthropic's Tunnels API. It is called with GET on `/v1/tunnels/{tunnel_id}/certificates`, and the only identifier in that path is `{tunnel_id}`, the tunnel's ID. As part of an API in research preview, the operation requires the beta header below, and the API may change without a deprecation period.

```http
GET /v1/tunnels/{tunnel_id}/certificates
anthropic-beta: mcp-tunnels-2026-06-22
```